Linking a deal on the slide to Capital IQ requires its `transaction_id`, so that value is captured for every funding round. Alongside it come the date the round was publicly announced, the date it officially closed and the amount raised. Pre-money and post-money valuations are taken if disclosed. The remaining items are lead investors, round type (Series A, B, C, etc.), security terms, advisors and the pricing trend, recorded as up-round, down-round or flat. This is the per-round extraction list of funding-digest, the S&P Global plugin's deal flow skill.